Handover notes for a newsroom fact-checking tool mention Claude Fable 5 in one place and Claude Mythos 5 in another. Elif, who has just inherited the code, needs to understand both models: what they can do, what they changed in the Claude API, and how their availability was staged.

One Claude Platform page answers for the pair. "Introducing Claude Fable 5" documents Claude Fable 5 and Claude Mythos 5 together, covering their capabilities, API changes and availability stages. It is at `https://platform.claude.com/docs/en/about-claude/models/introducing-claude-fable-5.md`, and a web fetch tool or `curl` returns it as Markdown because the URL ends in `.md`. Elif should watch the version number. Claude Fable 5.2 and Claude Mythos 5.2 have their own shared page, "What's New in Claude Fable 5.2", so the introduction page is the right one for the version 5 models in her notes.